**We never enabled classifier refusals in our cloud deployment of Claude, so we can skip handling them, can't we?**

There is nothing to enable. Classifier refusals, which safety checks on requests and responses produce, are always on in the Messages API. Their status is Available on Amazon Bedrock, Amazon Bedrock (bedrock-runtime), Claude Platform on AWS, Claude Models on Google Cloud and Microsoft Foundry, for the models that each platform lists.

If your app calls a listed model, check for `stop_reason` set to `refusal` before reading the content. These fields come from a refused Claude Opus 5.5 request:

```json
{
  "model": "claude-opus-5-5",
  "content": [],
  "stop_reason": "refusal"
}
```

The HTTP status is 200, so your error handlers and automatic retries won't catch it.